A document control clerk finds the customer's corrective action form plain and dated. Before a completed copy goes out, she wonders whether Claude will tidy it up with a more polished look.

The root-cause-capa skill in the Claude for Manufacturing plugin tells Claude not to. Following the plugin's shared style file, referenced as `../../../shared/artifact-style.md`, its rule is to "never restyle a controlled document into the house look." An 8D, the eight-discipline report sent to a customer against a contractual format, is such a controlled document. The reasoning is stated in one line: "Styling it would make it wrong, not nicer." Claude is instead told to work in the plant's or the customer's own template, captured during the plugin's `onboarding` skill. The clerk should expect the 8D draft to keep that template's appearance, however plain it is.